speed-to-lead names both a skill and a command in the Claude Small Business plugin (Pro, Max, Ultra, Team or Enterprise plan). The speed-to-lead skill answers new inquiries fast with a reply and real meeting times, and it flags hot leads for the owner. The /speed-to-lead command is broader: it answers new inquiries on nights and weekends and updates the CRM, by running speed-to-lead, outreach-composer and crm-autopilot.